Scheduled lectures at Omar's university run on Zoom, and he doesn't want every lecturer to remember to switch on the transcription feed by hand. His backend should start it.

According to the RTMS bot example in the partner-built Zoom plugin for Claude, Zoom RTMS (Real-Time Media Streams) can optionally be started through the REST API. The request is a POST to the meeting's `rtms` endpoint with a Bearer access token and a JSON body:

```bash
curl -X POST "https://api.zoom.us/v2/meetings/{meetingId}/rtms" \
  -H "Authorization: Bearer YOUR_ACCESS_TOKEN" \
  -H "Content-Type: application/json" \
  -d '{
    "type": "meeting"
  }'
```

The response carries an `rtms_id` and a status:

```json
{
  "rtms_id": "abc123def456",
  "status": "starting"
}
```

This step is optional, since a host can also start RTMS from the Zoom client. Either way, the bot still has to receive the `meeting.rtms_started` webhook before it connects.